**`inferenceBedrockAwsCliPath` in Claude Desktop on 3P**

`inferenceBedrockAwsCliPath` holds the absolute path to the `aws` executable for Claude Desktop on 3P (third-party inference) with Amazon Bedrock. It is a string key labeled **AWS CLI path** and has been available since version 1.13576.0. If the key is left unset, the app finds the executable on PATH. In the **Bedrock credentials** card, it is an optional field for the named-profile approach.